# How to prepare a Windows machine for PDF and PowerShell work in Claude Code

This walkthrough suits a Windows project in which Claude Code reads long PDF manuals and writes notes through PowerShell commands.

**1. Know how PDFs are read.** Claude Code's Read tool lets Claude take in a short `.pdf` file whole. For anything beyond 10 pages, Claude passes a `pages` parameter with a range such as `"1-5"`, and a range can span up to 20 pages. A 60-page manual therefore takes at least three range reads.

**2. Put `pdftoppm` on your `PATH`.** If a page-range read fails with `pdftoppm is not installed`, poppler-utils is missing. On Windows, install a poppler build that places `pdftoppm` on your `PATH`. Teammates on other systems can use a package manager:

```bash
# macOS
brew install poppler

# Debian and Ubuntu
apt-get install poppler-utils
```

**3. Don't rely on your PowerShell profile.** The PowerShell tool, which runs PowerShell commands natively for Claude, is in preview and does not load profiles.

**4. Plan without a sandbox.** During the preview, the PowerShell tool has no sandboxing support on Windows.

**5. Check what encoding your notes will have.** Claude Code looks for `pwsh.exe` (PowerShell 7+) and uses `powershell.exe` (PowerShell 5.1) as the fallback. Under PowerShell 5.1, files that the tool writes with `>` or `>>` redirection are UTF-8:

```powershell
"Chapter 1 reviewed" > notes.txt
"Chapter 2 reviewed" >> notes.txt
```